**Telling an embedding model whether text is a question or stored content**

Lena builds a search feature over a gardening club's articles so that Claude can answer members' questions. Her code turns both the articles and the members' questions into vectors through one identical call, and she wants a way to mark which is which.

Those vectors are embeddings, and the `input_type` parameter makes the distinction. According to the evaluation in the Claude Cookbook's Retrieval Augmented Generation (RAG) guide (July 2, 2024), which pairs Claude with embeddings from Voyage AI, `input_type` specifies whether the input text is a query or a document. Its possible values are `"query"` and `"document"`.

Lena sets `input_type` to `"document"` when she embeds the articles for her knowledge base, and to `"query"` when she embeds a member's question. The guide generates its embeddings with the `voyageai` Python library, which needs a Voyage AI API key.